# Questions and answers: management quotes in an S&P Global earnings preview

The `earnings-preview-single` skill, from the partner-built S&P Global plugin in Anthropic's `financial-services` GitHub repository, has Claude write an HTML earnings preview with a sourcing appendix. Several of its rules govern material from earnings calls.

**How many quotes go in, and where?**
Three to four key quotes from the most recent call. They appear as blockquotes inside the narrative, where they act as supporting evidence. A separate "Key Management Quotes" heading is not allowed.

**Does commentary without a number need a link?**
Yes. Qualitative claims are treated like numeric ones, and each must be an `<a class="data-ref">` tag leading to its appendix entry:

```html
<a href="#ref-25" class="data-ref">management flagged tariff headwinds as the primary margin risk</a>
```

No fact should appear without a traceable source in the appendix.

**What does the appendix row hold?**
For quotes, management commentary and guidance, it gives the verbatim excerpt sentence, the speaker and title, the transcript's full name, and the `key_dev_id`, the identifier used to fetch that transcript. The skill's illustrative example is:

```
"We expect comp sales growth of 3-4% in Q4" — CEO John Furner. Source: Q3 FY2026 Earnings Call Transcript (key_dev_id: 12345678)
```

**Where in the appendix do such rows sit?**
Rows are grouped under subheadings, and Transcript Claims is one of six. The other five are Financials, Valuation, Estimates & Consensus, News & Analyst Commentary, and Stock Performance. The appendix uses a smaller font size, 10-11px.